**Q: Passed `limit=10` to a Claude Admin API list call in Python and my loop printed far more than ten rows. Bug?**

That behavior is expected. In the Python SDK, `limit` on these list methods sets the page size, not the total number of results. Iterating fetches more pages as needed. This holds for the Admin API lists of organization users, invites, workspace members, and API keys. To stop after ten items, end the loop yourself:

```python
import anthropic

client = anthropic.Anthropic()

invites = client.organization.invites.list(limit=10)

for count, invite in enumerate(invites, start=1):
    print(f"{invite.id}: {invite.email} ({invite.status})")
    if count == 10:
        break
```

Without the `break`, the loop continues through the remaining pages of invites.